Which option suits a developer on AWS whose priorities are quick access to Claude features and AWS Marketplace billing? Amazon Bedrock's `bedrock-runtime` endpoint, with its `InvokeModel` and `Converse` APIs, is one way to reach Claude from AWS, but there is an alternative that Anthropic runs itself. It bills through AWS Marketplace, and its feature access is typically, though not guaranteed to be, same-day. Its name is Claude Platform on AWS.